**Is there a way to work on my Framer site from inside a Claude conversation?**

Yes. The Claude marketplace on claude.com lists a Framer plugin, and its purpose is to let you design, update and publish Framer websites from your chat with Claude. The listing sums it up with the line "Design, update, and publish websites with Framer," and it carries an "Add to Claude" button. The three verbs cover different stages of the work on a site: designing it, updating what is already there, and publishing the result. With the Framer plugin, you can request all three in the conversation.